Fatima's Claude rollout plan has special-case footnotes for her company's regulated function scattered across five pages, and they no longer read as one policy.

Claude Enterprise handles such a function as one posture through the ordinary system rather than five separate exceptions. Payments & Trust, at Claude Academy's example company Pluto, shows the set:

- **Structure:** its own group.
- **Access:** the same surfaces as neighboring groups, Claude Code held until visibility reporting is in place, and read-only connectors.
- **Governance:** approve-first.
- **Spend:** a group cap sized like any other, with every increase request looked at before approval.
- **Visibility:** the shorter organization-wide retention window, with the Compliance API on and a named reader in the security review.

Fatima rereads her five entries together and needs no special machinery. If a whole organization is regulated, that set is its baseline.